Users of a restaurant-discovery app ask what is open nearby tonight, and the developer has been appending the city name to every message in the hope of getting local results.

The `user_location` parameter of Claude's web search tool localizes search results to a user's location. Its `type` must be `approximate`, and at least one of `city`, `region`, `country` or `timezone` has to be provided. In the Messages API it goes on the tool definition:

```json
{
  "type": "web_search_20250305",
  "name": "web_search",
  "user_location": {
    "type": "approximate",
    "city": "San Francisco",
    "region": "California",
    "country": "US",
    "timezone": "America/Los_Angeles"
  }
}
```

The app need not fill in all four fields. If a diner's profile holds only a city, `type` plus `city` satisfies the requirement.